**Worked example: finishing a Docker Compose restore of self-hosted Claude Managed Agents**

An operator has rolled back an upgrade of self-hosted Claude Managed Agents on Docker Compose by restoring a database backup. She has two terminals open. The first is where she runs `docker compose`. The second is pointed at the server as a client, and she avoids `docker compose` there because it would pass her client's variables to the server.

She begins by starting the workers that she had stopped. Back in the first terminal, she starts the sandboxes along with the rest of the stack:

```bash
docker compose up --build -d
```

Her clients stay stopped while she tests. She starts a session and asks the agent to run a command. It runs, so she restarts the clients. A failure would have meant troubleshooting with the clients still off.

Her deployment uses the Files API, and outputs written after the backup are lost in a restore. To get a list of the files whose contents are gone, she runs `cma-server files audit`, following the documentation that ships in the new release's archive, meaning the release she rolled back from.

One item is left: the database with the `_upgraded` suffix, which holds what clients wrote between the backup and the restore. Dropping it can't be undone, so she keeps it until she is sure those records aren't needed. Then, in the old Compose directory, she runs:

```bash
docker compose exec -T postgres sh -c 'psql -U "$POSTGRES_USER" -d postgres -c "DROP DATABASE ${POSTGRES_DB}_upgraded"'
```